At a university, an administrator named Farid looks after Claude use for several departments, each with its own workspace. All traces land in one shared tool, and when a department reports trouble he has to ask its developers which calls are theirs.

OpenTelemetry spans from the Claude API and the Anthropic SDK can carry two string attributes that answer this. `anthropic.organization.id` holds the organization ID, and `anthropic.workspace.id` holds the ID of the workspace that the work runs in.

When the chemistry department reports errors, Farid filters spans by `anthropic.workspace.id` using that workspace's ID. If traces from more than one organization reach the same tool, `anthropic.organization.id` separates them. Both belong to the common attributes that spans can have, which is not a promise that they appear on each span, so his queries should allow for spans without them.